The length limit error in Claude reads: "Your message will exceed the length limit for this chat. Try attaching fewer or smaller files or starting a new conversation." It appears when a message exceeds the maximum input length allowed. The message is too long as it stands and needs to be shortened before it is sent to Claude. The error text itself suggests reducing attachments or opening a new conversation.